A schedule that has become paused and no longer starts sessions on self-hosted Claude Managed Agents may have lost something it uses. An archived or missing vault, for instance, leads the server to refuse the run and pause the schedule. The errors recorded on runs guide the repair of the scheduled deployment, and the credential to list those runs with is the server API key.